Unused workspaces, pending invites that serve no further purpose and member roles that nobody has reviewed lately each have a remedy on Claude Platform: archive the workspaces, delete the invites, and audit roles and permissions on a regular basis. When cleanup includes revoking access, verify that each such request succeeded, since access survives a failed one. These are recommended practices for the Admin API.